**I tried `?page=2` on the external storage list, like in other APIs I've used. Is that how pagination works here?**

The `page` parameter takes the value that the previous response gave you. To list your customer-owned storage buckets for Enterprise Frontier Safeguards (in beta), call the Admin API endpoint, then pass each response's `next_page` as `?page=`:

```
GET /v1/organizations/external_storage
GET /v1/organizations/external_storage?page=<next_page>
```

Results come newest first. A page holds 20 results unless you pass `?limit=`, which allows up to 1,000 per page. Each result is an External Storage, meaning Anthropic's record of a bucket rather than the bucket itself.